Paused agents can become unpaused, and grant credentials can be removed, when a self-hosted Claude Managed Agents deployment returns to a database backup. Even a pause from risk detection is lifted if it was set after the backup. For deployments with workload authorization grants, the rollback rules for grants are required reading beforehand. For pauses, any doubt about whether an agent was paused or a sandbox was force-stopped since the backup means following the procedure titled "Keep a pause through a database restore."